**Can I let Claude Code fix the expired `ant` token for me?**

*I run Claude Code with the Bash sandbox enabled while building a Ruby app on the `anthropic` gem. When the 401s start, it would be handy to just say "run `ant models list`" and keep going. Any downside?*

Yes. With the Bash sandbox on, an `ant models list` run by Claude Code itself can't save the renewed token, and you may then have to sign in from scratch. Type the command yourself at the Claude Code prompt, prefixed with `!`:

```
! ant models list
```

If it fails, sign in again the same way with `! ant auth login`. The renewal is needed because the Ruby gem, through at least version 2.22.0, reads an `ant auth login` sign-in but doesn't renew it after expiry.